**Working out the exact moment of deletion**

A support team lead is telling her agents when an old Claude conversation will vanish. The company's Claude Enterprise organization keeps chats for 30 days, and she assumes that removal happens at the same time of day as the final message.

That 30-day limit is a custom retention period, set by a Primary Owner or Owner through the Enterprise plan's custom data retention controls. Deletion occurs at midnight UTC on the scheduled day, regardless of the hour of the last message. For example, with a 30-day retention period, a conversation whose last message was at 3PM UTC on March 1 is deleted at midnight UTC on March 31.

Agents in other time zones need to convert midnight UTC to local time. Once deleted, the conversation cannot be recovered.